For adding an idea, listing ideas or listing idea groups, Claude has `create_idea`, `list_ideas` and `list_idea_groups`. When the need is to look up the account, get one channel or see the channels in a list, the matching tools are these:

```
get_account
get_channel
list_channels
```

The six belong to the Buffer plugin in the Claude Marketplace, which ties Claude to a user's account in Buffer, a tool for planning, scheduling and analyzing social media posts.